**The five helpers of a manual tool loop in the Anthropic Go SDK**

A manual tool-use loop is code that calls the Claude Messages API, runs the tools Claude asks for, sends back the results and repeats. In the Anthropic Go SDK, a small set of symbols carries each step.

A response arrives as a `Message`, while the history you send is a slice of `MessageParam`. The method `resp.ToParam()` performs that conversion in one call, so the assistant turn can be appended before any tool call is processed.

The loop then consults the stop reason. `anthropic.StopReasonToolUse` is the `StopReason` constant that decides whether to go on: tools run only when `resp.StopReason` equals it, because any other stop can cut a tool call off.

Each element of `resp.Content` is a `ContentBlockUnion`, and a type switch on `block.AsAny()` reveals the actual variant. For an `anthropic.ToolUseBlock`, `variant.JSON.Input.Raw()` yields the tool input as a raw JSON string, ready for `json.Unmarshal`.

Finally, `anthropic.NewToolResultBlock(id, content, isError)` builds a `tool_result` block, and the variadic `anthropic.NewUserMessage(blocks...)` packs all results into one user turn.

```go
messages = append(messages, resp.ToParam())
if resp.StopReason != anthropic.StopReasonToolUse {
    break
}
toolResults := []anthropic.ContentBlockParamUnion{}
for _, block := range resp.Content {
    switch variant := block.AsAny().(type) {
    case anthropic.ToolUseBlock:
        var in struct {
            A int `json:"a"`
            B int `json:"b"`
        }
        if err := json.Unmarshal([]byte(variant.JSON.Input.Raw()), &in); err != nil {
            log.Fatal(err)
        }
        toolResults = append(toolResults,
            anthropic.NewToolResultBlock(block.ID, fmt.Sprintf("%d", in.A+in.B), false))
    }
}
if len(toolResults) == 0 {
    break
}
messages = append(messages, anthropic.NewUserMessage(toolResults...))
```

This fragment sits inside a `for` loop, after the API call, and omits the handling of paused turns from server-side tools.